Deleting the first message of a Slack thread ends Claude Tag's work in that thread. The session closes and is archived rather than deleted, and its transcript, the record Anthropic stores of the thread's work, still includes the deleted message. Claude doesn't respond in that thread anymore, so continuing the work requires starting a new thread.